Step 4 of the month-end-prep skill in Anthropic's Small Business plugin looks for duplicates in Zoho Books by scanning invoices and expenses separately, under the same rule used for Xero. A pair matches when it has the same `customer_name` (invoices) or `vendor_name` (expenses), the same `total` within 0.01 in the base currency, dates within 5 calendar days of each other, and either both unpaid or one paid inside the window. The usual false positives are recurring expenses (`recurring_expense_id` set) and invoices created from a recurring invoice (`recurring_invoice_id` set), so Claude shows the id to the owner.